Claude for Manufacturing supports four connectors: Microsoft 365, Oracle NetSuite, Infor M3 and Autodesk Fusion. They are not all set up the same way. Autodesk Fusion is the only one declared in the plugin's `.mcp.json` file, while Microsoft 365, NetSuite and M3 are enabled in Claude. NetSuite and M3 are the two ERP options, and a plant runs one of them.